**What options does the Claude Code sandbox give me for masking credentials that aren't plain strings, like JWTs or AWS keys? And can I commit them in my project's settings?**

Claude Code 2.1.224 added three groups of sandbox credential-masking options. For structured environment values there are `extract` and `onExtractNoMatch`. JWT-aware masking uses `decode: "jwt"` together with `maskClaims`. AWS SigV4 re-signing is handled by `awsPairs` and `sigv4`.

Two conditions apply to all of them. They need `network.tlsTerminate`, and they are honored only when they come from user settings, managed settings or `--settings`. Project settings are not on that list, so committing them there would have no effect.